A consulting firm's backup tool processes a queue of session IDs in order. One entry fails repeatedly with a 503 ending in "for this session. Try again later.", and hundreds of others wait behind it.

This is the "retention overrides" error of the Claude Compliance API, as worded on the retrieve and messages endpoints for local sessions, which run on users' machines. A retention or data-handling setting could not be evaluated yet, and that can persist for an extended period, so blocking the queue gains nothing.

The tool should skip that session ID, finish the rest of the export, and try the session again on a later run. On returning, it starts the session's messages walk from the beginning, without the `page` parameter, because messages page cursors expire 24 hours after the walk's first page.